Why did the grader send a report back for revision? In Claude Managed Agents (beta), the answer is not available while scoring is under way. The grader, which checks each iteration against an outcome's rubric, keeps its reasoning opaque: the `span.outcome_evaluation_ongoing` heartbeat identifies the outcome through `outcome_id` and shows that grading is running, not what the grader is thinking. A client that wants the grounds for the verdict waits for `span.outcome_evaluation_end` and reads the text in its `explanation` field.